Code Review's All repositories setting is affected by unlinking a GitHub organization as of Claude Code 2.1.319. Unlinking the organization now also turns off that organization's All repositories setting in Code Review. Relinking does not restore it: the setting stays off until the user turns it back on.